**Moving our self-hosted Claude Managed Agents deployment from the memory backend to Postgres. Will it keep generating a server API key for me?**

It won't. Automatic key generation happens only with `store.backend: memory`: when you set no key there, the server creates one, writes it to a file, and logs that file's path.

With `store.backend: postgres`, the server API key is required and has no default, so you supply it yourself. The setting is `server.api_key`, and its environment variable is `CMA_SERVER__API_KEY`. Since credentials never go in the settings file, use the variable. There is one exception to the requirement: if `auth.refuse_server_api_key` is `true`, a PostgreSQL-backed server doesn't need the key.